**I chose Skip all approvals, and Claude still asked before deleting files. Is it broken?**

This is Claude Desktop on 3P. I expected zero prompts in my task.

**Answer:** It's working as designed. The **Skip all approvals** mode (Claude Desktop 20.3155.0 or later) removes most prompts, but Claude still asks before changing something outside the task. That covers adding another folder to the task, deleting files in a folder, saving a skill, and creating, changing, running, or deleting a scheduled task.

Some websites also keep their prompt: certain sites in the built-in browser and, in Claude in Chrome, sites that Anthropic rates as high-risk. On versions before 20.24353.0, Claude can ask about other sites in Claude in Chrome too. Separately, tools set to `"ask"` or **Always ask**, and built-in connectors' write tools with no policy entry, still prompt.